Several hundred employer career pages have to be read whenever a job-board startup refreshes its listings. Its developer set up a cheap reading helper for small lookups and now wants these big batches to land on that helper too, away from the expensive main model.

In Claude Managed Agents (beta), work with many pieces suits a workflow run, which handles it better than a roster of spawned threads. Name the cheap worker under `workflows` in the lead's `multiagent_20261001` block. In this research setup that list holds only the worker's ID, while the `subagents` list also carries `{"type": "self"}`. Python SDK:

```python
multiagent={"type": "multiagent_20261001",
            "subagents": {"type": "enabled", "predefined_agents": [worker.id, {"type": "self"}],
                          "inline_agents": {"type": "disabled"}},
            "workflows": {"type": "enabled", "predefined_agents": [worker.id],
                          "inline_agents": {"type": "disabled"}}}
```

Here `worker` is an agent on `claude-haiku-5-5`. The lead's `system` prompt also needs a line saying when to start a workflow run.